**Q: Do background subagents in Claude Code get the same tools as foreground ones? I'd always figured the only difference was blocking.**

Blocking isn't the only difference. A foreground subagent holds up the main conversation until it completes and a background subagent runs concurrently, but background subagents also run with a smaller set of built-in tools than foreground subagents do.

There are two exceptions to the reduced tool set: conversation forks, and foreground subagents that have been resumed.

This matters in practice because, with nothing configured, a subagent other than `web-fetch` that Claude spawns from your main conversation starts in the background. If a subagent seems to lack a built-in tool you expected, consider whether it was running in the background.